The house style rules written into its prompts are what set a small firm's Claude-based product-description generator apart. When a furniture retailer offers to host the safety data in its own cloud account, the founder considers accepting and obfuscating the wording of those rules as a workaround.

Under Enterprise Frontier Safeguards (EFS) on Claude Platform, the way to keep prompts from a customer is for the vendor to hold the bucket itself. In a customer-held bucket, the vendor's prompts are stored encrypted as Sealed Safety Data that the customer can't read, but the customer can read Transcripts (readable copies of prompts and responses) and Safety Cases, which show part of that text. A customer who holds the bucket and sends requests might also infer the system prompt, tool definitions, and tool results. To protect the style rules, the founder keeps the bucket in the firm's hands.